`org_member_invites_disabled` and `org_member_invites_enabled` are a pair of activity types in the Claude Compliance API feed at `GET /v1/compliance/activities`. The first records that an admin disabled member invites for the organization, and the second records that an admin enabled them. Neither type adds fields of its own. Each carries only the common fields `type`, `actor`, `id`, `created_at`, `organization_id` and `organization_uuid`.